**Who answers when a Claude feature is on neither Google Cloud list**

Sometimes a capability shows up neither among the supported features nor under "Features not supported". The person to ask in that case is your Anthropic account representative. A different question, which models can use a given feature, is settled by the **Availability** part of that feature's page. Both routes apply to Claude Models on Google Cloud (Anthropic managed), the Anthropic-run Claude API with access and billing handled by Google Cloud. Four broad areas need no such inquiry, because the offering names them as supported: Claude Code, Claude Managed Agents, the Models API and the Messages API.